IdP groups are the groups of users defined in an organization's identity provider (IdP), and on Claude Enterprise they are what role-based access controls (RBAC) refer to. RBAC references groups, not individual users, so an admin preparing a Claude Cowork rollout creates the IdP groups before configuring RBAC. Nesting is not supported. When a group contains another group, only the direct members of the group sync.